Section 10 of the NIH/FDA clinical protocol template in the anthropics/healthcare clinical-trial-protocol skill is titled Supporting Documentation and Operational Considerations. Its subsection 10.1 is Regulatory, Ethical, and Study Oversight Considerations, whose subheadings should describe the regulatory and ethical considerations and the context for the conduct of the trial. The guiding ethical principles followed by the study are found elsewhere, in the Statement of Compliance at the beginning of the protocol.